Gating advanced media features on browser capability, certifying devices for kiosk or controlled endpoint environments, capturing a structured report so that support staff can troubleshoot for a customer, and showing a diagnostics page ahead of the Meeting SDK join action all depend on client-side diagnostics. These are the four high-level scenarios for the Zoom Probe SDK named by probe-sdk, a reference skill of the Zoom plugin in Anthropic's knowledge-work-plugins repository.